Adding a channel manager can move that member to Custom roles, and the move can remove their other access. According to the Claude Code 2.1.295 changelog, a confirmation step before the move was added to the admin settings. The same entry lengthened, from 10 minutes to 30, the time that Claude's settings confirmation cards remain open in a Slack channel. Both changes belong to Claude Tag.